Oluwaseun, a freelance contractor, tested a client's Zoom chat integration on his laptop and is about to take it live. He intends to copy the same pair of keys onto the live server, and he also wonders whether he has to create a new pair himself.

He does not create them. As the Team Chat setup guide in the Zoom plugin (Anthropic's knowledge-work-plugins repository) explains, Zoom's app build flow automatically generates a Client ID and a Client Secret for both the Development and Production environments.

Copying the test pair would be a mistake, though, because the guide notes that development and production credentials are different. The values Oluwaseun used while testing belong to Development. For the live deployment he uses the Client ID and Client Secret that Zoom generated for Production.